"CLI is for humans. MCP is for agents" is the boundary that Twilio's Michael Carpenter set for the Feature Factory, his Claude Code project, before writing any business logic. Under it, the MCP server reads logs, sends test messages, checks call status and validates configurations, and it never invokes CLI commands. Carpenter's reason was that the Twilio CLI (command-line interface) deploys functions, purchases phone numbers and manages infrastructure, operations that cost money, change production state and are hard to reverse.